**How could an agent alter a `read_only` memory store's files in a self-hosted Claude Managed Agents sandbox, and how do I shut that off completely?**

In self-hosted Claude Managed Agents (beta), the worker keeps a local copy of each attached memory store under `/mnt/memory/`, and `read_only` leaves some paths to it open. Commands the agent runs with the `bash` tool can modify that copy. Custom tools and MCP servers that you serve from the sandbox can too, since they run with the worker's permissions.

Preventing local changes takes two steps. Disable the `bash` tool for the agent in question, and don't give it any custom tool or MCP server that writes to the sandbox's filesystem.